**Q: We already stream meetings with `@zoom/rtms` and now want to add Video SDK sessions. My understanding is that the join call stays the same. Is that right?**

That's right. The SDK Quickstart in the partner-built Zoom plugin's RTMS skill states that `client.join(payload)` transparently accepts both identifiers: `meeting_uuid`, used for meetings and webinars, and `session_id`, used for the Video SDK. You pass the webhook payload through unchanged:

```javascript
client.join(payload);
```

What differs between these Zoom products is the webhook event name, for example `meeting.rtms_started` versus `session.rtms_started`. Your handler has to recognize each name, and the rest of the RTMS protocol is identical across them.